Moving a computer use agent from Claude Haiku 4.5 to Claude Haiku 5.5 takes more than a model ID swap if the agent runs on Google Cloud or the Claude API. On both platforms, the newer model needs a specific toolset for computer use, so code built for the older Haiku can break. The toolset to send is named `computer_toolset_20260801`.